An investment committee member has been misled before by forecasts that sounded sure and rested on thin evidence. He wants to know how strongly to read each statement in a trial forecast.

The calibration rule in the style guide of Anthropic's Clinical Trial Forecast skill governs that wording. Certainty words ("will", "cannot", "unreachable") are banned on estimates and on medium- or low-confidence evidence. Every headline claim carries a confidence level, written H/M/L, together with its load-bearing assumption. Derived numbers are given as ranges, not points. The governing limit is that the text may not be more confident than the material it rests on. For each headline claim he can look for the confidence letter, the assumption that supports it and, where a number was derived, its range.